**Q: Every small push triggers another review under our Claude Approvals policy. Can the earlier one carry over?**

It can. In `.claude/approvals.yml`, write a condition for that classifier under the `reuse` key in an enforced rule, meaning one that isn't in observe mode. Approvals can then reuse the classifier's earlier review or answer after a push.

```yaml
# on a rule
    reuse:
      claude/code_review: "claude/diff <= same_intent"
```

Here `claude/diff` is the classifier that rates how much the pull request changed since the earlier answer. When it gives no answer, a condition that reads it keeps nothing. Write `reuse` on every rule that matches the files. Even with it in place, some pushes can still get a new, billed review.